A freelance front-end developer borrows the subagent definitions file from a client's automation and tries it for a normal chat-style session, giving its path to `--agents`. Claude Code declines to start:

```text
Error: --agents takes a JSON object, or a file path only with --print (-p)
```

Nothing in this message points to the file's contents. It means Claude Code read the `--agents` value as a file path in an interactive session, and paths are accepted only in non-interactive runs.

He can go either way. To stay interactive, he passes the definitions as an inline JSON object instead of a path. To keep using the file, he adds `-p`, which runs the prompt non-interactively. Reading `--agents` from a file requires Claude Code v2.1.281 or later.